A freelance curriculum writer has clients in Ohio, Texas and Oregon. Each client expects materials that match its own state's academic expectations, and he also needs to see the smaller pieces inside each broad requirement and how learning moves from one requirement to the next.

Learning Commons, a plugin for K-12 education in the Claude marketplace, addresses all three needs. Connecting it to Claude lets a user align with the academic standards of all 50 states, which includes his three. It also lets the user break those standards into granular learning components, meaning finer-grained parts of a standard. Finally, it lets the user trace learning progressions.

To set this up, he opens claude.com/marketplace/plugins/learning-commons-knowledge-graph and uses the "Add to Claude" link to connect Learning Commons to Claude.